**Timeline of a review, from routing to saved memo**

Once it has an agreement, `/commercial-legal:review` (part of the Commercial Counsel plugin in Anthropic's claude-for-legal repository) directs Claude through the following stages.

**Routing.** Titles determine which review skill applies. Where they leave real ambiguity, as with a document called "Agreement" that lists no exhibits, Claude reads the first two pages of the body, stops there and routes.

**Confirmation.** The `confirm_routing` value, found under `## Review preferences` in the plugin's CLAUDE.md configuration file, decides whether Claude checks with the user. It defaults to `true` and counts as `true` when absent. The plugin's cold-start interview should raise the question, and `false` is available to the user as trust builds.

**Review.** Each selected skill's workflow is followed in full. Multiple skills run in sequence, and their findings are integrated into one memo, never separate ones.

**Escalation check.** CLAUDE.md holds a matrix of reviewer authority. An issue beyond that authority causes Claude to invoke escalation-flagger, which routes the issue and drafts the ask.

**Follow-up offers.** Four are listed:
- a stakeholder summary for the business owner
- a redline .docx with tracked changes
- creation of a contract lifecycle management (CLM) record, if a CLM is connected
- an entry in the renewal register, if auto-renewal was found

**Output.** The deliverable is a complete review memo in the format of the skill that ran. It opens with the routing decision, works through each deviation, gives specific redline language and names an approver. Its location follows the House style section of CLAUDE.md, which says where work product goes.